**Right spans selected, token total still too high**

Even after filtering to the correct Claude OpenTelemetry spans, a token sum can come out inflated. Check first whether the observability platform deduplicates spans. A retried delivery is one way the same span arrives again, and on a platform that keeps both copies, you count each span once by its trace ID and span ID. Check next whether the query adds prompt cache attributes. It should not, because cache-read and cache-write tokens are part of `gen_ai.usage.input_tokens` already.